An error reported mid-run by a Claude Managed Agents session (beta) is not necessarily the end of that session, since a retry may follow. A shell loop reading `ant beta:sessions:events stream` in Anthropic's `ant` CLI should show the problem and then wait for the next line. With `err:error.message` in the stream's `--transform`, this command shows the message and substitutes `unknown` if there is no message:

```sh
printf '\n[Error: %s]\n' "$(jq -r '.err // "unknown"' <<<"$event")"
```

The event type that gets this print-and-continue treatment is `session.error`.